If you want to sign off personally every time Claude uses one particular connector tool, for example an email-sending tool, the permission to pick is "Always ask." It covers both chat and Claude Cowork, and Claude is built to request approval for that tool whichever mode is active, even Skip. Dispatch and research don't fully support it yet. A missing option has two possible explanations: the rollout to Pro, Max, Ultra, Team and Enterprise plans is gradual, and organization settings come first on Team and Enterprise plans.